**Pull request description: harden the Security posture activity forwarder**

This service reads `org_security_control_attestation_updated` activities, which log changes to attestations on the Security posture page, from the Compliance API's Activity Feed and forwards them to our log store. The change has five parts.

**Startup check relaxed.** The README and config validator demanded two scopes. A Compliance Access Key that covers the organization works with `read:compliance_activities` alone or `read:org_audit` alone. The Compliance API must still be enabled.

**Allowlists removed.** We dropped any activity whose `control` or `action` we did not recognize. Unlisted values are now forwarded as they arrive, and unexpected fields are ignored without an error. The code that split `control` on underscores is gone, since identifiers such as `oauth_conditional_access` are opaque.

**Save labels corrected.** `attested` now reads "recorded where none existed", `changed` reads "saved with another value", and `renewed` reads "saved with the same value". A `changed` activity whose `created_at` is on or before October 23, 2026 (UTC) and whose `status` matches `previous_status` gets the same-value label, because `changed` could cover such saves through that day.

**`has_comment` column deleted.** This column of ours was never filled. The feed carries no comment text and no sign that a comment was saved. A comment edit means a fresh save, which is logged as an ordinary same-value save, so we cannot infer the column from `action` either.

**"Page disabled" rule retired.** The rule implied that we would notice whenever the Security posture page was switched off or back on. The feed records only some of those events at best, and a detection rule should not be trusted for them.

Reviewers: please look closely at the UTC boundary in the label logic.